**Q: Can I talk to Claude in the Chrome side panel instead of typing? I'm new to this and can't tell if there's something to set up.**

Yes, the Claude in Chrome side panel has dictation. It was announced in the Cowork part of the release notes for Claude Desktop v1.37937.0, dated 2026-08-25. There is one setup step: open the settings of the Claude in Chrome extension and allow the microphone. You give that permission a single time, not before each use. If you haven't allowed the microphone in the extension's settings yet, do that first, then dictate your message in the side panel.